On Linux and WSL2, a sandboxed `git` command in Claude Code may run without one of your global configuration files when that file is a symlink, because it can stay unreadable at its own path. A second limit concerns where files live: the files named by a configuration file aren't re-opened when that configuration file lies in a place sandboxed commands can write, whether directly or through a symlink. Claude Code makes this decision separately for every file. Both rules govern how git configuration is re-opened under `permissions.blockReadsOutsideWorkingDirectories`, which requires v2.1.257 or later.